**Q: Prereqs for the Zoom plugin's recording download setup? I assume `recording:read` is the scope it lists.**

That assumption is correct. The Recording Download Pipeline use case in the Zoom plugin from anthropics/knowledge-work-plugins lists four prerequisites. Cloud recording must be enabled, since the pipeline works on Zoom Meeting cloud recordings. You need a webhook endpoint to receive Zoom's recording events. A storage bucket must exist as the destination, whether on S3, GCS, Azure or a similar service. The fourth item is the `recording:read` scope, the permission named for this pipeline.